# How the Anthropic Terraform provider finds and checks its identity

The Anthropic Terraform provider settles two questions before it changes anything: which credential to use, and whether that credential points where the configuration expects.

**Finding a credential.** The provider checks six places in a fixed order and takes the first credential it finds:

1. `profile`, `api_key`, or `auth_token` in the provider block
2. The `ANTHROPIC_API_KEY` environment variable
3. The `ANTHROPIC_AUTH_TOKEN` environment variable
4. The profile that `ANTHROPIC_PROFILE` names
5. The federation environment variables
6. The active profile

**Pinning the organization.** On the Claude API, `organization_id` is required in every provider block; cloud platforms use other arguments. The ID appears on the Organization settings page in the Claude Console and in the output of `ant auth status`. Ahead of any plan or apply, the provider verifies that the credential belongs to that organization and stops with a "refusing to plan or apply" error when it doesn't.

**Pinning the workspace.** The `workspace_id` argument is optional on the Claude API, and its value is listed under Workspaces in the Claude Console.

```hcl
provider "anthropic" {
  organization_id = "00000000-0000-0000-0000-000000000000"
  workspace_id    = "wrkspc_00000000000000000000000"
}
```

In the usual case this argument is a check. The credential decides the workspace, and a mismatch ends the run with an error. A personal or service account key scoped to the organization is the exception, because it acts in the workspace that `workspace_id` names.

**Where the pins are read.** Both arguments come from the provider block and nowhere else. The federation environment variables `ANTHROPIC_ORGANIZATION_ID` and `ANTHROPIC_WORKSPACE_ID`, and the settings with the same names in a profile file, are part of the credential. A `workspace_id` inside a profile, for instance, names the workspace to sign in to.